**What would cause Helm to fight over the replica count during a self-hosted Claude Managed Agents upgrade, and how do I get past it?**

A conflict on `.spec.replicas` tells you that the most recent change to the number of replicas was made by something other than Helm.

Read the error and see which fields it lists. Provided that `.spec.replicas` is the sole field in conflict, repeat the Helm command you just ran and add this flag:

```bash
--force-conflicts
```

Nothing else in the command needs to change. That fix is conditional on the single field, so it doesn't cover an error that names other fields alongside `.spec.replicas`.